Timing determines how an MCP (Model Context Protocol) server that supports tasks asks its client for input. Suppose it must decide whether to go ahead at all and has not yet returned the task handle, a `CreateTaskResult`: it runs the SEP-2322 multi round-trip request flow on the original request. Suppose instead the task is already executing and then needs an answer: SEP-2663, the Tasks Extension proposal created 2026-04-27 and preserved as a Final historical record, directs that case to `inputRequests` and `inputResponses`.